A lung disease researcher transferred first-pass cell labels from a reference onto his spatial sample. He would like the model to take those labels as a starting point, and he needs the exact calls that make it do so.

In the scvi-tools skill of Anthropic's bio-research plugin, resolVI is the semi-supervised method that learns cell type assignments from spatial data. His initial predictions belong in `adata.obs["predicted_celltype"]`. The setup call names that column through `labels_key`, and `semisupervised=True` makes the model use the labels. Training runs with `max_epochs=50`:

```python
scvi.external.RESOLVI.setup_anndata(
    adata,
    labels_key="predicted_celltype",  # Initial cell type predictions
    layer="counts"
)

model = scvi.external.RESOLVI(adata, semisupervised=True)

model.train(max_epochs=50)
```

Both the setup call and the constructor come from `scvi.external`, not `scvi.model`. The `layer="counts"` argument points to the copy of the counts that he stored while preparing the data.